Spreadsheets often arrive with stray spaces, uneven capitalization, numbers saved as text, dates in several formats, repeated rows and columns that mix data types. Anthropic's anthropics/financial-services repository on GitHub includes a skill for these problems: it has Claude correct the first five and flag the mixed-type columns. That skill is named clean-data-xls, and it sits in the financial-analysis vertical plugin.